**I've got a messy problem and honestly I keep thinking I'll need to see how this goes before I know what I want. Should I still send it to Claude Code in the cloud?**

That thought is a signal to consider a local session instead, meaning Claude Code running in Claude Desktop, your terminal, or your IDE. A cloud session runs on cloud infrastructure and suits well-defined tasks that you can describe fully, leave, and review when they're finished. Locally, you can watch Claude work in real time, stop or redirect it if something goes wrong early, and refine your request as you learn. That back-and-forth fits exploratory work with unclear requirements and tasks that need frequent course correction.